A platform administrator added a script that runs whenever a Claude Code session begins. Now developers report that Claude Code won't start in VS Code, and the timeout message says SessionStart hooks hadn't finished.

SessionStart and Setup are Claude Code hooks whose run time can hold up startup. The VS Code extension and Agent SDK applications stop a Claude Code process that doesn't report ready in time, producing the `Subprocess initialization did not complete within` error. When that message names SessionStart or Setup hooks as unfinished, the administrator should first check how long those hooks run. There are then three remedies: make the slow hook finish sooner, lower the hook's `timeout` field if it is a non-async hook, or remove the hook.